**`send()` and `stream()` as separate steps**

`send()` and `stream()` were two distinct session methods in the V2 session API of the TypeScript Agent SDK, which was removed in version 0.3.142. `send()` dispatched the message, and `stream()` streamed the response back. Because the two were explicitly separate, adding logic between turns was easier, for example processing a response before sending the follow-up.

```typescript
await session.send("What is 5 + 3?");
for await (const msg of session.stream()) {
  // process the response here
}
await session.send("Multiply that by 2");
```